`session.thread_created` and the `session.thread_status_*` events are a thread's lifecycle events in Claude Managed Agents (beta). For threads of a dynamic workflow run, they are cross-posted to the primary thread and the thread webhooks are sent, as for any child thread. Message events aren't cross-posted. Since the primary stream then mixes status events from several threads, check `session_thread_id` to separate a run thread's status from the primary thread's own.